Before launching a plant-identification app, a Java developer sits down to write a loop that resends a call to Claude whenever it fails. Part of that work is already done. The Anthropic Java SDK, the library for calling the Claude API from Java, repeats certain failed requests on its own. With default settings it makes the original attempt plus as many as two retries, so one call can reach the API three times in total.

Only some failures qualify, such as dropped connections, timeouts, 429 Too Many Requests and 5xx server errors. No extra setup is needed to get this behavior:

```java
AnthropicClient client = AnthropicOkHttpClient.builder()
    .fromEnv()
    .build();
```

A hand-written loop would sit on top of those three attempts. If a different count suits the app, the client builder's `maxRetries` method changes it.